"Trusted Trademark Intelligence from Clarivate CompuMark" is the tagline of a trademark plugin that appears in the Claude marketplace on claude.com. People who want trademark search available inside Claude can use the "Add to Claude" link on that marketplace page. The plugin bearing this tagline is named Clarivate IPOne CompuMark Trademarks.